**Q: Has anyone senior at TELUS said what they think of working with Anthropic?**

Yes. Jaime Tatis, Chief AI Officer at TELUS, commented on the relationship in Anthropic's customer story about the Canadian communications technology company. Tatis said: "Our partnership with Anthropic has been invaluable. Their commitment to building reliable, ethical AI aligns perfectly with our vision for democratizing AI access while maintaining trust and safety."

The remark links two aims that TELUS holds together: putting AI in the hands of its broad workforce, and keeping trust and safety intact while doing so. In the same statement, Tatis said that TELUS had transformed how 57,000 team members work in just a couple of years.